**Screenshot pixels are Claude's coordinate space**

If your desktop driver returns a screenshot and `claude-opus-5-6` (or another supported model) answers with the point `[640, 360]`, that point refers to pixels in the screenshot image, and your method receives `[640, 360]` untouched. The beta computer toolset of the Python and TypeScript SDKs, `BetaAbstractComputerToolset20260801`, passes points through unchanged. This holds for every kind of point in the computer use tool: both corners of the `region` in a `zoom` call, every `start_coordinate`, and every `coordinate`.